A finance operations lead opens his company's TRES Finance environment and finds a long list of wallet addresses with no names attached. He wants a proper address book but dreads copying each address by hand. The `tres-export-3rd-party-contacts` skill in the TRES Finance plugin for Claude Code handles the collection part. It pulls out every 3rd-party address, meaning any address the organization does not own, and writes them to an XLSX workbook that serves as the starting point for a contacts list. The work is split between the two sides. Claude extracts the unidentified addresses, removes duplicates and enriches each one with activity data such as transaction counts and fiat volumes. What remains for the lead is labelling: he decides who each address belongs to and writes in the names.